`Couldn’t set the model: Settings file is not valid JSON` is an error in the Claude Code VS Code extension. It also appears in the wording `Failed to set model: Settings file is not valid JSON`. Both versions report that the model could not be set because the settings file isn't valid JSON, and both have the same fix: repair the broken settings file.